**Q: We want our Claude API tutoring agent to answer more briefly. Isn't comparing reply quality turn by turn enough to approve that?**

Not for a multi-turn agent. A shorter reply changes what the student sees, and that can change what happens next: a trimmed hint might prompt a follow-up question that the longer hint would have headed off. Scoring replies in isolation can't reveal this, and neither can a script whose user messages stay the same whatever the agent says. Measure the change on an eval, a scored set of test conversations, in which the user turns respond to the agent's replies. Fewer output tokens shorten each reply's time to finish, but only that kind of eval shows the effect on later turns.